A travel-itinerary company resells a Claude-powered planner to agencies. Its operations lead wants a fresh encryption key for the stored prompts and responses, and her draft runbook ends with "destroy the previous key the same afternoon."

Only the first half of that plan works. The company uses Enterprise Frontier Safeguards (EFS), a beta that Google Cloud labels Preview, on Claude Models on Google Cloud (Google managed). EFS keeps retained data in a Cloud Storage bucket in the platform's project. To replace the EFS key, the platform creates another key and saves it the same way that it would save a replacement bucket, signed in as an admin.

The runbook's last line has to go. The previous key must keep working until it expires, since Anthropic still needs it for the data that is already stored.